After two weeks of refining spacing and color on a banking app mockup, a senior designer worries that an AI tool would throw away her work and generate something new.

Holly Li, product manager for Figma Make, addressed this concern in Anthropic's case study on Figma. She described the team's design philosophy: "AI should meet designers where they are. If you've already crafted the perfect design, you shouldn't have to start over. Claude adds the interactivity while respecting every pixel you've placed." In practice, Figma Make, the Claude-powered prototyping product, accepts mockups copied from Figma Design as its starting point. Li also spoke about starting from text. The team saw improvements with each Claude update, and she said, "A prompt now generates sophisticated designs with gradients, varied typography, and thoughtful motion."